**Fix now, ask why, leave it: sorting `/code-review` findings in Claude Code**

"Fix now", "ask why" and "leave it" are the three piles for findings from Claude Code's `/code-review`, the command that reviews a change in a clean context.

1. **Fix now:** a real problem that matters and must be fixed.
2. **Ask why:** a finding you can't quite verify or that seems off. Reviewers reading code changes cold can also miss things.
3. **Leave it:** a real problem that is small or inconsequential. These can often be batched into a group of fixes for one future session.